How many profiles does a platform create for an Enterprise Frontier Safeguards (EFS) customer? One, unless the customer serves Claude to customers of their own, in which case two. Handing a profile on to a different customer is ruled out, since the eligibility mark applies only to the customer it was made for. Changes should be avoided and are limited to one in any 30-day period. To keep track, the platform saves the user profile ID alongside its customer record.